"Which of our team spaces have been shelved, and how many are there?" A newly hired operations coordinator needs that answer for a cleanup of the company's Jira Cloud site.

The endpoint is `GET /rest/api/3/project/search`, described in the Jira API reference that ships in the jira-api skill of Anthropic's claude-tag-plugins repository. It returns a paged project list and accepts the parameters `query`, `typeKey`, `categoryId`, `orderBy`, `expand` and `status`. The `status` value is `live`, `archived` or `deleted`, so the shelved projects come from:

```
GET /rest/api/3/project/search?status=archived
```

The response has the shape `{values,startAt,maxResults,total,isLast}`. The projects themselves are under `values`, `total` answers the counting question, and `isLast` shows whether another page remains to be fetched.